"High-level guide with references" is the first progressive disclosure pattern in the skill-creator skill from Anthropic's financial-services repository. Progressive disclosure means loading a skill's content into context in stages. Under this pattern SKILL.md holds a quick start and links out for advanced features, as in the PDF example:

```markdown
# PDF Processing

## Quick start

Extract text with pdfplumber:
[code example]

## Advanced features

- **Form filling**: See [FORMS.md](FORMS.md) for complete guide
- **API reference**: See [REFERENCE.md](REFERENCE.md) for all methods
- **Examples**: See [EXAMPLES.md](EXAMPLES.md) for common patterns
```

The design has Claude load FORMS.md, REFERENCE.md or EXAMPLES.md only when needed.